**Seeing Claude Enterprise the way Copilot is seen**

The visibility that Purview provides for Copilot and the broader Microsoft AI ecosystem is also available for Claude Enterprise users. A team that wants one central view of activities in both Claude Enterprise and Claude Platform, inside Data Security Posture Management and Audit, gets it from the Microsoft Purview integration built on the Claude Compliance API. Its insights are drawn from two sources, chat conversations and the Claude activity feed. Prompts and model responses from Claude Platform are outside what the Compliance API exposes, so conversation content comes from Claude Enterprise.